**Supplying skill files from disk or inline with Terraform**

A skill's files can come from two places when you publish it with the Anthropic Terraform provider. For a file that already exists on disk, including a binary one, point `source` at it. For text that you would rather write in the Terraform configuration, use `content`. Each file uses one of these and never both, and it always needs a `path` stating where it lives inside the skill. These arguments go in the `file` blocks of an `anthropic_skill` resource.

```hcl
file {
  path   = "my-skill/logo.png"
  source = "assets/logo.png"
}
```